The manifest of a Claude Code plugin is the file `plugin.json`, stored in the plugin's `.claude-plugin/` directory. It holds the plugin's metadata along with the `userConfig` values, which are the values Claude Code prompts the user to supply. The file is optional, since Claude Code loads a plugin that has none. When the manifest does exist, `name` is its single required field.